**Avoiding generic answers, and deciding what to share first**

Generic answers are what an AI tends to produce when it lacks context about a scientist's work. The remedy is to supply that context and make it carry over from one session to the next. An earlier step comes before any work is handed over: settling on a plan for collaborating with the AI and on which data feels comfortable to share. Both practices are taught in the first two sections of Claude Academy's beta course AI Fluency for Scientists.